**Glossary: terms in Claude Enterprise project spend reports**

The entries below apply to Usage and Cost Analytics API reports by claude.ai project and project tag, available in beta to Claude Enterprise organizations.

**Project tag.** A key and value that an organization places on a claude.ai project, for instance `cost_code` set to `CC-4410`. Where departments pay for their own projects, grouping one report by project and by this tag lists last month's spend for every project beside its cost code.

**Tag key.** The form of a tag's name that a request uses. Find the name on the tags page under Organization settings (claude.ai/admin-settings/tags), make it lowercase, and turn each space into an underscore. Cost code turns into `cost_code`. Besides the key, reporting by tag requires access to project tags and projects that have been tagged, either in claude.ai or through the Admin API.

**`group_by`.** The parameter that decides what a row stands for. The value `claude_project_id` splits the report by project, and `tags.claude_project[cost_code]` splits it by a tag's value. A request can carry one of them or the two together. The part in square brackets is your own tag key, while `claude_project` never changes.

**Row.** With both groupings, a row is one pairing of a project and a tag value. Pairings without any usage or cost don't appear.

**`null`.** The marker for something missing. A project that has no value for the tag shows its ID with a `null` tag. Usage that happened outside every project has `null` in both places.

**`amount`.** The figure for charging departments: cost with discounts applied and credits not yet subtracted. It can differ from the invoice. The value is a decimal string counted in cents, so `"86400.000000"` equals $864.00 USD.